Stopping Claude Desktop on a Linux device from asking Anthropic's update hosts whether a newer version exists takes two controls at once: **Block automatic updates** on the Claude for Government Config page, and `disableAutoUpdates` in the Linux configuration file `/etc/claude-desktop/managed-settings.json`. Their reach ends at that check. New versions still arrive through apt on devices set up with the standard installer, or from the agency on devices set up with the offline installer, because the Linux app never fetches or installs updates on its own.